Two credentials in one call are rejected by v2 of the Python `anthropic` SDK, whether the call builds a Claude API client or derives one through `copy()` or `with_options()`. The five arguments that count are `api_key`, `auth_token`, `credentials`, `config` and `profile`, and `None` values are ignored. The exception is `ValueError`, where v1 used `TypeError` for pairs drawn from the last three only.

```python
Anthropic(api_key=key, auth_token=None)   # accepted
Anthropic(api_key=key, auth_token=token)  # ValueError
```

`AnthropicAWS`, a platform client, raises nothing for a key plus a token and sends the key.